Second-look review, where another agent checks every item of a Claude Managed Agents (beta) dynamic workflow run, costs about one additional agent per item. Three limits follow for its use. Omit it when the user wants the job cheap or fast. When reviews could push the job past the run's limit of 1,000, have each agent take several items. And keep it to the items of a run: an agent that answers one question at a time still works out each answer itself, without added checkers.